A furniture retailer's assembly helper is moving from Claude Sonnet 4.6 to Claude Sonnet 5.5. Reviewing the change, an engineer notices that no request has ever said how much work Claude should put in.

That is the effort level, and it belongs in the request as `output_config.effort`. Defaults differ across Claude models, so an unset value leaves the choice to whichever model is called. The sensible starting level also depends on the model and the workload together.

These two models show the point. Claude Sonnet 4.6 defaults to `high`, yet `medium` is recommended for most applications. Claude Sonnet 5.5 defaults to `high` on the Claude API, but chat and other latency-sensitive work should start at `medium` or `low`. For the helper's chat, the Python SDK call on Claude Sonnet 5.5 can pass:

```python
output_config={"effort": "medium"}
```